**Q: New to this. We've been holding customers' Anthropic API keys, and I'd like to stop. How do I get someone onto Linked billing instead?**

Linked billing, in the Claude Platform OAuth beta, lets you bill a customer's Claude organization without using their key. The migration for one customer goes like this:

1. Link the customer, and save the `connection_id` that identifies the connection between their organization and their user profile.
2. Stop sending requests with their key. Bill their requests as your app's operator service account, with `bill_to: "user_profile"` set in `billing_policy`.
3. Delete the API key that you stored for them, and let the customer know that it's been deleted.